When a number is illegible, the stated rule is to flag it as unreadable instead of guessing a value. A second rule limits access to business data: a skill reads what the current run needs, and it writes nothing beyond what the user has approved. Anthropic sets out both safeguards in the README of its Small Business plugin for Claude.